**Create an agent, then retrieve it, with no `jq`**

Setup scripts often create a resource and immediately refer to it. Anthropic's `ant` CLI can hand over the new identifier as plain text:

```sh
AGENT_ID=$(ant beta:agents create --name "My Agent" --model '{id: claude-sonnet-5-6}' --transform id -r)
ant beta:agents retrieve --agent-id "$AGENT_ID"
```

Two flags do the work on this beta Claude API call. `--transform id` is a GJSON path that selects the `id` field of the response, and `-r` (`--raw-output`) drops the surrounding quote marks so the variable holds only the ID.